# Four gates to pass before estimating a progress-updates ticket

A ticket reads "show what the Claude agent is doing between tool calls." Progress updates, the short notes that Claude writes at those points, may be the answer. Check four conditions in order before sizing the work.

**Gate 1: the API.** The `thinking.display: "updates"` setting belongs to the Messages API alone. A Managed Agents agent lacks a `thinking` field, so there is nowhere to set a display value. If the agent runs there, rewrite the ticket around session events.

**Gate 2: the model.** It must be one of these nine.

| Family | Model IDs |
|---|---|
| Sonnet | `claude-sonnet-5-5`, `claude-sonnet-5-6` |
| Opus | `claude-opus-5-5`, `claude-opus-5-6` |
| Fable | `claude-fable-5`, `claude-fable-5-1`, `claude-fable-5-2` |
| Mythos | `claude-mythos-5-1`, `claude-mythos-5-2` |

`claude-opus-5-6` is Claude Opus 5.6, and `claude-fable-5-2` is Claude Fable 5.2.

**Gate 3: the platform.** Seven entries carry the feature, all in beta: the Claude API, Amazon Bedrock, Amazon Bedrock (bedrock-runtime), Claude Platform on AWS, Claude Models on Google Cloud (Anthropic managed), Claude Models on Google Cloud (Google managed) and Microsoft Foundry. The bedrock-runtime entry has its own rule: the beta name goes in the request body's `anthropic_beta` array.

**Gate 4: the terms.** The team has to accept a beta feature, and `thinking-display-updates-2026-08-18` must accompany each request, including every request of a long tool loop. For the ticket's data-handling line, record that progress updates are eligible for zero data retention (ZDR), with restrictions applying to Covered Models.